**When project settings define the gateway and a background session misses it**

You opened Claude Code's agent view, a research preview, in a project whose settings configure the gateway, and a background session now shows `No LLM gateway`. The gateway address, `ANTHROPIC_BASE_URL`, and the credential that goes with it belong in a file that a respawned session reads. Two files qualify: `.claude/settings.local.json` inside the project that session belongs to, and `~/.claude/settings.json`. Add both values under the `env` block of either one. The working directory doesn't matter for the final step, which restarts the session:

```bash
claude respawn <id>
```